**`anthropic-version` and `anthropic-workspace-id` on Delete a Message Batch**

`anthropic-version` and `anthropic-workspace-id` are the two headers listed for the Claude API's Delete a Message Batch endpoint, `DELETE /v1/messages/batches/{message_batch_id}`. Each takes a string value, and each is marked optional. This request, which deletes a batch that has finished processing, sets the first header and omits the second:

```bash
curl https://api.anthropic.com/v1/messages/batches/$MESSAGE_BATCH_ID \
    -X DELETE \
    -H 'anthropic-version: 2026-10-21' \
    -H "Authorization: Bearer $ANTHROPIC_API_KEY"
```